# How to set up the host for a browser that Claude drives

The browser toolset in the Claude Python and TypeScript SDKs (beta) connects Claude's browser use tool to a browser operated by your driver, the code that carries out each call. These steps prepare the machine where that browser runs.

**1. Give each session its own container or VM.** Dedicate it to the browser and grant it minimal privileges. Run as a non-root user, and make the root filesystem read-only where the browser allows it.

**2. Limit what the container can see.** Mount nothing from the host except the upload and download directories you configured, if there are any. Leave credentials out of the environment. Share no filesystem with other tools that Claude can call.

**3. Start from a fresh profile.** The profile must not be signed in to any account whose data or actions you wouldn't hand to Claude. `javascript_exec`, the toolset member that runs script in a page, has the page's own authority, which includes its cookies, its storage, and its signed-in sessions.

**4. Keep the API-calling code outside the container.** That code holds your API key and the conversation. The toolset runs in the same process as that code, whether you use the tool runner (the SDK helper that runs the agentic loop) or call `tool_result` (`toolResult` in TypeScript). The browser therefore has a different filesystem from the toolset, and you should treat it as a remote browser.

**5. Distrust what comes back.** Everything a page returns is untrusted. That covers page text and screenshots, and also console entries, network entries, tab titles, and download names.